**I assumed I had to pick one financial Skill per project. Is that how it works?**

That limit doesn't exist. Many financial workflows benefit from using several Claude for Financial Services Skills together instead of relying on a single one. The six Skills cover comps analysis with public and private peers, discounted cash flow (DCF) modeling, initiating coverage research, strip profile or business overview creation, due diligence data pack creation, and earnings analysis.

Some outputs suit other steps in the work. The due diligence data pack Skill, for instance, produces normalized data for comps analysis and modeling. Claude determines when each Skill is needed from your request, and you can also name a Skill explicitly. All six are in research preview, open only to Claude for Financial Services users granted access through the waitlist.